`BedrockBackend` targets the `InvokeModel` API on Amazon Bedrock's `bedrock-runtime` endpoint in the Anthropic Java SDK. It does not cover every Bedrock case: requests to the `bedrock-mantle` endpoint belong to a sibling class, `BedrockMantleBackend`. The two classes come in the same artifact, `com.anthropic:anthropic-java-bedrock`, and each can be created with `fromEnv()` or `builder()` before it is passed to the client builder.

```java
// InvokeModel API on bedrock-runtime
AnthropicClient client = AnthropicOkHttpClient.builder()
    .backend(BedrockBackend.fromEnv())
    .build();
```